`auto` is a Claude Managed Agents (beta) permission policy under which your `user.message` events can lead the server to allow a tool call that it would otherwise deny. In a multiagent session, nothing inside a subagent's session thread counts as your intent. Your client posts no messages in that thread. The messages that the primary thread's agent sends to the subagent are not treated as coming from you either.